Giving to any of 1.5 million+ US charities from a single account, at a time the donor chooses, is what the Daffy MCP listing in the Claude marketplace says Daffy offers. By the listing's account, the tax deduction comes when the member contributes, contributions can take the form of cash, stock or crypto, and the money can be invested to grow tax-free. The listing calls Daffy a donor-advised fund.